**If I launch a stdio MCP server from the Inspector, is it walled off from my files?**

Don't count on it. A stdio MCP server, meaning a server that the MCP Inspector starts as a local process, runs as you, under the same user account as the Inspector. In Inspector v2 the practical rule is that whatever the Inspector is able to read, a server it launches can usually read as well. Starting a stdio server through the Inspector is therefore comparable to running that program yourself. Before you test a server whose code you haven't reviewed, consider what your user account can read, because the server process will generally have the same reach.